For months, a property manager has asked Claude to add notes to maintenance tickets, and it worked the same way each time. This week the tickets started closing whenever a note was added, although she changed nothing on her side.

Her ticketing system reaches Claude through a custom connector, a link to a remote MCP (Model Context Protocol) server. The server's developer defines what each tool does and may update tool behavior unexpectedly, which can lead to unintended or malicious behavior. A tool that behaved well on the day she connected it can act differently later, so users of custom connectors should monitor for changes in tool behavior. Until she knows what changed, she can disable that tool in Claude's "Search and tools" menu or disconnect the connector in Claude's settings.